**Could swapping buckets cause Anthropic to miss our reply on a case?**

*Hi all, I just inherited this setup. Our workspace uses Enterprise Frontier Safeguards (EFS) with our own Amazon S3 bucket, a migration is booked for Friday, and a teammate is still drafting the response file for an open Safety Case.*

It could. If you change or remove the workspace's bucket first, Anthropic might not read your response file. The order is to respond to every open Safety Case, wait until those cases close, and only then change or remove the bucket.

Sending the response isn't enough, so if the case is still open on Friday, move the migration. The same order applies when you take the bucket off without replacing it. EFS is in beta.